**Q: I heard the "Ship your first Managed Agent" workshop at Code w/ Claude 2026 was mostly a slide talk about agent theory, with nothing actually built. Is that right?**

No. The workshop, held in San Francisco on May 7, 2026, was organized around building and shipping a working agent on Anthropic's Managed Agents platform. The example project was an incident-investigator agent. Attendees defined an Agent, an Environment and a Session, streamed events, and wired up custom tools, and the whole build fit in six functions. Gagan Bhat of Anthropic led the 45-minute session.